Even access that still exists in your cloud can fail a check, if it was configured by a method that the Verification Portal for Claude Platform has stopped accepting. Removed access fails as well, and so does access that nobody ever set up. Any of these three situations can make a refresh of a linked AWS account, Google Cloud project or Azure subscription report “Couldn’t verify access”. The link survives in the meantime, and you resolve the message by granting access again.